# Help desk runbook: the first launch after updating to Claude Desktop v6.6395.0

Use this runbook for tickets that follow the update to Claude Desktop v6.6395.0 (2026-11-17).

**Ticket: "My session doesn't start right away."**
The session may be waiting for Claude Code to download. The release made sessions wait after an app update rather than start a much older copy left on the computer. In third-party deployments, only Code sessions wait, and an older copy still starts when the download doesn't finish in time.

**Ticket: "Settings vanished on my Mac."**
Check for two configuration profiles. This breaking change made the app ignore a user-level profile on any Mac with a machine (computer-level) profile. The diagnostic report lists what was lost. For Macs not yet updated, move the needed settings, retention periods among them, to the machine profile first.

**Ticket: "Claude shows the claude.ai sign-in page" (third-party deployment, macOS).**
The connection was probably set only at user level on a Mac with a machine profile, where it stops working. It belongs in the machine profile. Setup's `.mobileconfig` export became a machine profile in this release.

**Ticket: "My local MCP server stopped in Chat."**
Claude Code's managed `allowedMcpServers` and `deniedMcpServers` began covering servers added under Settings > Developer in Chat and Cowork, not only in Code. The person should see a notice about the refused server.

**Ticket: "I'm new and can't use my Claude API key" (third-party deployment).**
Look for Claude Code managed settings that restrict sign-in, such as `forceLoginMethod`. With those in place, a person without a third-party setup can't use a Claude API key. Claude Console sign-in is also unavailable if the settings require another method. Existing setups and other providers are unaffected.